**Runbook: a workflow run has gone quiet**

*Scope:* Claude Managed Agents (beta) sessions whose agent has dynamic workflows on, meaning the agent may start runs that divide a job among many agents.

**1. Pull the events.** No notification will be pushed to you, since `workflow_run.*` events come without webhooks. List the session's events, or read the stream of its primary thread. This is the whole view available: the workflow and the agent's calls that start and manage runs are hidden from clients.

**2. Don't read the thread count as a fault.** The server adds session threads to a run as the workflow calls for them, so a small number at a given moment doesn't show that anything failed.

**3. Find the latest status event for the `workflow_run_id`.** `workflow_run.status_ended` means the run is over, and its `result` tells how. `workflow_run.status_idle` means it was paused, although the event gives no reason.

**4. Compare spend with the session budget.** A session budget caps what the session spends, runs included, and runs pause once the session reaches it.

**5. Check the unit.** `max_list_cost.amount` counts cents. Someone who wanted $500 and typed `"500"` set a $5 cap. A value of `"25000"` allows $250.00, which is far from $25,000.

**6. Resume.** Raise the budget or remove it. Runs that the budget paused then continue, and `workflow_run.status_running` is sent again.

**If the session has no budget,** the budget isn't the cause of the pause, and you can't attach one now. A budget has to be set when the session is created, so add it to the code that creates future sessions.